**`BatchCreateRequestParams::builder()` followed by `BatchCreateRequest::builder()`**

`BatchCreateRequestParams::builder()` and `BatchCreateRequest::builder()` run in sequence to make a single entry for the Claude Message Batches API in the Anthropic Rust SDK. The first describes the call itself: model, messages and `max_tokens`. The second wraps those params together with a `custom_id`, the label that identifies the entry in the results.

```rust
let params = BatchCreateRequestParams::builder()
    .model("claude-opus-5-6")
    .messages([MessageParam::user(prompt)])
    .max_tokens(16000)
    .build();
BatchCreateRequest::builder().custom_id(id).params(params).build()
```